Tomasz runs an internal portal that shows AI-drafted project proposals. His parser guesses where each proposal begins and ends within chatty replies, and sometimes the proposal lands in a file instead.

For Claude Agent SDK plan mode (`permission_mode="plan"`, where the agent plans without executing), the Claude Cookbook chief of staff notebook solves this in the prompt. Its Python prompt string includes these lines:

```text
1. **DO NOT use the Write tool** - Output your plan directly in your response text
2. **DO NOT save to any files** - I will handle saving the plan myself
3. **Wrap your ENTIRE plan inside `<plan> </plan>` XML tags** in your response
- Do NOT use Write, Edit, or any file-saving tools
```

Forbidding file-saving tools keeps the plan in the response, and the XML tags make extraction reliable. The notebook's agent, configured with `claude-opus-5-5`, may still save with the Write tool despite such instructions, so Tomasz should also capture Write calls.